An unfamiliar caller on your storage bucket or encryption key is a reason to contact your Anthropic account team. This applies to the Amazon S3 bucket and the optional customer-managed AWS KMS key that you connect for Enterprise Frontier Safeguards on Claude Platform on AWS, a beta feature. You find such callers by reviewing logs that you hold yourself, and the service that provides them is AWS CloudTrail.